On Hamid's workstation at a robotics lab, there is no Homebrew, snap, pacman or dnf. He writes control scripts in Lua and still wants code intelligence and diagnostics for them in Claude Code, so he needs another way to get the required program.

Manual installation is that other way. The README for lua-lsp, the Lua language server plugin for Claude Code in Anthropic's anthropics/claude-plugins-official repository, says the Lua language server can be installed manually by downloading pre-built binaries. They are on the releases page at https://github.com/LuaLS/lua-language-server/releases.

The README lists this route after its package manager options, which are Homebrew for macOS, snap for Ubuntu/Debian, pacman for Arch Linux and dnf for Fedora. The manual route names no package manager command, so Hamid goes to the releases page and downloads a binary from there.